`memory_sync_interval` and `memory_sync_deletions` are the two `EnvironmentWorker` options for memory stores in self-hosted Claude Managed Agents sandboxes (beta). `memory_sync_interval` (TypeScript: `memorySyncIntervalMs`; Go: `MemorySyncInterval`) is the shortest time between two syncs of the attached stores while the session runs, with a default of 15 seconds. No timer drives it: the worker checks the interval after each call to a tool that runs in your sandbox. `memory_sync_deletions` (TypeScript: `memorySyncDeletions`; Go: `MemorySyncDeletions`) determines whether files the agent deletes locally are deleted from the store too.